**`ending_at` and `1m` bucket limits in the Usage and Cost Analytics API**

`ending_at` marks the end of the reporting range, and the beta Usage and Cost Analytics API requires it whenever `time_bucket_width` is set. Per-minute (`1m`) buckets can span at most 24 hours in one request. Both rules are stricter than on the legacy Claude Enterprise `usage_report` and `cost_report`, where `ending_at` is optional with `bucket_width` and `1m` buckets can cover up to 31 days.

```
starting_at=2026-09-01T00:00:00Z&ending_at=2026-09-02T00:00:00Z&time_bucket_width=1m
```